**Claude Code workspace: the exception for workspace keys**

The Claude Code workspace departs from the usual rule for workspace API keys on Claude Platform. Ordinarily a workspace API key continues to work when a user is removed from the organization. Inside the Claude Code workspace, every key is bound to the member who created it. Once that member is removed from the organization, the key stops working, and anything still sending it loses access.